**Q: I figured describing my actor in detail would keep him consistent across segments in Seedance 2.0 R2V. Hair, shirt, room, all of it. Good practice?**

The QuickDesign skill says it works against you. With Seedance 2.0 Reference-to-Video, verbose re-descriptions of what a reference already shows dilute the reference anchor, which leads to drift between segments in face, hair, wardrobe, setting and smaller props. The skill's example of a wrong prompt spells out a young man's messy brown hair, beard, black t-shirt, room and lighting. Its right version points to the reference image by its label, `@Image1`:

```
@Image1 in the same setting. Hands at his sides. He says: "..."
No music score. No subtitles or on-screen text.
```